**How to fetch an organization member with curl (Claude API, beta)**

These steps call Get User, the beta Claude API endpoint that returns one member of your organization.

1. Put the member's ID in a shell variable named `USER_ID`. It fills the endpoint's only path parameter, `user_id`, which is a string identifying the User you want.
2. Make your API key available as `ANTHROPIC_API_KEY`.
3. Run the request:

```bash
curl https://api.anthropic.com/v1/organizations/users/$USER_ID \
    -H 'anthropic-version: 2026-10-21' \
    -H "Authorization: Bearer $ANTHROPIC_API_KEY"
```

Each line of the command has one job. The URL is the host `https://api.anthropic.com` followed by the path `/v1/organizations/users/{user_id}`, with the shell substituting your variable for the final segment. The endpoint uses the GET method.

The first `-H` flag sets `anthropic-version`. Get User accepts this header as a string and treats it as optional; the value used here is `2026-10-21`.

Authentication happens in the second `-H` flag. The key travels as a bearer token, which means the `Authorization` header contains the word `Bearer`, a space, and then the key. Keep the double quotes on this line so that the shell expands `$ANTHROPIC_API_KEY` into the real key. The version header contains no variable, which is why single quotes work there.

To look up a different member, change `USER_ID` and run the same command again. Neither header depends on which person is being retrieved.